**A click landed past the right edge of my screen. What do I answer?**

Hello! I run Claude's computer use toolset (`computer_toolset_20260801`) against a small virtual desktop. One `left_click` pointed outside the display, and my code replied "ok" without clicking. That feels wrong.

**Answer:** Report it as a failure. Coordinates outside the display bounds get a `tool_result` with `is_error: true`, and so does any action that fails to run. Write a message that says what went wrong:

```json
{
  "type": "tool_result",
  "tool_use_id": "toolu_01A09q90qw90lq917835lq9",
  "toolset_name": "computer",
  "content": "Error: The click coordinate is outside the display bounds.",
  "is_error": true
}
```

If you resize screenshots, remember that Claude gives coordinates in the pixel space of the full-display screenshots it receives, so scale them back to your screen. When the failed click sits inside a multi-action turn, the later actions in that turn aren't run.